"Preparing your security program for AI-accelerated offense," an article by members of Anthropic's Security Engineering and Research teams, gives six rules for submitting vulnerability reports to others. The reporter should state the bug and its impact in plain language, walk through the code path, provide a working reproduction, include a proposed patch, disclose AI involvement upfront, and defer to the maintainer's judgment. These rules spell out the article's condition that a human verify a report and be willing to put their name on it.